Basic search and nothing more is what a developer gets from Claude on two platforms, Claude Models on Google Cloud (Google managed) and Microsoft Foundry (hosted on Azure). Requests there can look up current web content with `web_search_20250305`, the only web search tool version those platforms offer. Having Claude 4.6 or a later model, or Claude Mythos Preview, prune results with code before they enter context requires `web_search_20260209` or later. That feature, called dynamic filtering, is therefore unavailable on both.